Six weeks after shipping a Rust tool that drafts captions for a museum's audio guide, its maintainer wants to know whether the Claude API client has a method for something new, and a blog post she found shows calls that won't compile.

The official Anthropic Rust SDK, the `anthropic` crate, is in beta. A minor release, for example the step from 0.1 to 0.2, is allowed to change its interface, so an example written for another version may not match hers.

The reference that matches her build is already on her disk. After the crate is installed, its source sits under `~/.cargo/registry/src/`. Inside the crate's folder, `api.md` names every method, and the `examples/` directory contains complete programs. She checks both before writing the new call, and checks them again whenever she moves to a new minor version.